**We're on a Terraform release that is newer than 1.0 but older than 1.11. My understanding is that the Anthropic provider's minimum is met, with one feature out of reach. Have I got that right?**

Yes. The Anthropic Terraform provider requires Terraform 1.0 or later, so your release meets the basic requirement. The exception is write-only secrets: setting them requires Terraform 1.11 or later. If your configuration needs to set write-only secrets, upgrade Terraform to at least 1.11 first. If it doesn't, the README of anthropics/terraform-provider-anthropic asks only for Terraform 1.0 or later.